Some applications know what a user will ask about before they know the question itself. One example is a developer about to query roughly 150k tokens of SQLite b-tree source code, the files `btree.h` and `btree.c`. Because that material is already in hand, it can be sent to the Claude API and cached during typing. The pattern for this situation is speculative prompt caching, and those two SQLite files are the context in the Claude Cookbook demonstration published May 15, 2025.